**Checklist: four stock settings to confirm before adopting Field monitor in Claude Managed Agents**

Field monitor, a Claude Managed Agents quickstart that writes a weekly digest of changes in a technical field, arrives with a few terse values that are easy to skim past. Go through these before treating a copy as your own.

**1. Model and effort.** Confirm that `model` in the agent's frontmatter is an object with two nested keys. The template runs `claude-opus-5-6` with effort set to low.

```yaml
model:
  id: claude-opus-5-6
  effort: low
```

**2. The agent toolset.** Look for two items under `tools`. The first, `agent_toolset_20260401`, consists of a `type` and nothing else; the bare line is complete as the template has it. The second is the toolset for the Notion MCP server.

```yaml
tools:
  - type: agent_toolset_20260401
  - type: mcp_toolset
    mcp_server_name: notion
```

**3. The spending cap.** In the deployment, check the unit before judging the number. `max_list_cost` takes a `currency` and an `amount`, and the amount is a quoted string of cents. The stock value therefore limits cost to $5, and reading it as $500 overstates it a hundredfold.

```yaml
budget:
  type: limit
  max_list_cost:
    currency: USD
    amount: "500"
```

**4. The vault list.** The `Weekly field digest` deployment contains this line:

```yaml
vault_ids: []
```

No vault is attached out of the box, even with a Notion MCP server declared on the agent. An empty list in your copy is the shipped state and does not mean that something was lost in copying.